**Incident review: 400 errors after a model upgrade**

**What happened.** A support-ticket summarizer on the Claude Messages API was switched from Claude Sonnet 4.6 to a Claude 4.7-or-later model. Only the model name changed. Every request then failed with a 400 error.

**Cause.** The request body still carried this field:

```json
"thinking": {"type": "enabled", "budget_tokens": 8000}
```

This is extended thinking, a special case of thinking built for earlier Claude models. The developer fixes a token budget on each request, and Claude reasons against that budget before it begins its answer. The mode is needed only to get thinking from a model that lacks adaptive thinking. Claude Sonnet 4.6 still accepts it, in deprecated status, but Claude 4.7 and later models have no support for it and refuse any request that uses it.

**Fix.** The team moved the service to adaptive thinking, the recommended alternative, in three edits:

1. It deleted `budget_tokens`.
2. It changed the `thinking` type from `"enabled"` to `"adaptive"`.
3. It chose an effort level, the setting that controls thinking depth and cost on models with adaptive thinking.

**Follow-up actions.**

- Some behavior differs between the two modes, so the team rechecks summaries after the switch rather than assuming identical output.
- The team searches its other repositories for `budget_tokens`. A service may keep the setting if its model rejects adaptive thinking, or temporarily until its migration is done. Any other service moves to adaptive thinking, including one whose model accepts both modes.